**What version header and auth scheme does `ant` use when it lists agents?**

*I've always thought of the API key as going in `X-Api-Key`. Is that what the CLI does, and which API version does it declare?*

The `ant` CLI sends your API key in the `Authorization` header as a Bearer credential. The documented trace from `ant --debug beta:agents list`, which lists the beta agents resource on the Claude API, contains these two headers:

```text
Anthropic-Version: 2026-10-21
Authorization: Bearer <REDACTED>
```

In that example the version header is `2026-10-21`. `<REDACTED>` appears because the `--debug` flag hides API keys when it prints the request. To check the headers your own installation sends, add `--debug` to a command and read stderr.